Claude on Google Cloud is the offering through which teams run Anthropic's Claude models on Google Cloud. It pairs the models with the infrastructure, governance, and scaling that a team needs, and Anthropic says this lets teams go from prototype to production faster. Anthropic's page for the offering presents it as a way to build advanced AI agents and describes it as "Built for performance, safety, and scale."